A developer who wants an agent to fix failing tests and leave the result on a branch for teammates to inspect needs the code present when the session starts. The same goes for asking an agent to review a module or explain how it works. Self-hosted Claude Managed Agents covers these cases with Git repositories, cloned in the sandbox at the start. For loose files kept in no repository, move data in and out of the session instead.